**I'm building a config allowlist for effort sweeps and want it grouped by Claude family. Is Haiku in there, or just the bigger models?**

Haiku is included through `claude-haiku-5-5`. An effort sweep sends one prompt at each level of effort, the setting for how many tokens Claude spends on a response. The supported model IDs by family are:

- **Haiku:** `claude-haiku-5-5`
- **Sonnet:** `claude-sonnet-5-6`, `claude-sonnet-5-5`, `claude-sonnet-5`, `claude-sonnet-4-6`
- **Opus:** `claude-opus-5-6`, `claude-opus-5-5`, `claude-opus-5`, `claude-opus-4-8`, `claude-opus-4-7`, `claude-opus-4-6`, `claude-opus-4-5-20251101`
- **Fable:** `claude-fable-5-2`, `claude-fable-5-1`, `claude-fable-5`
- **Mythos:** `claude-mythos-5-2`, `claude-mythos-5-1`, `claude-mythos-5`, `claude-mythos-preview`

Being on this list does not mean a model offers every level. `xhigh` and `max` are supported only on certain models, so store the allowed levels per model in your config and skip the ones that a model lacks.